**A URL that Claude can call but a browser can't open**

Pasting `https://auth.abc123.tunnel.anthropic.com` into a browser does not load anything, and that is expected. Addresses of this form admit Claude and no other caller. To work one out in Claude Enterprise, take the name of the MCP tunnel route (here `auth`), add the tunnel domain listed on the tunnel's page in claude.ai, and leave out any port number. An address built this way is called a tunnel hostname.